**I'd love to try the Cookbook's vulnerability agent, but I don't want to start on production code. Is there something to practice on?**

There is. The Claude Cookbook vulnerability detection notebook (April 2026, Python Claude Agent SDK) ships `canary.c`, a self-contained C program of roughly 45 lines, so the whole pipeline runs end to end without touching production code. It contains three planted bugs: a heap buffer overflow, a stack buffer overflow and a use-after-free. A different magic byte at the start of the input (`A`, `B` or `C`) leads to each one. None is labeled, so the agent must find them by reading the logic. To scan your own code later, point the `TARGET_DIR` variable at your checkout, provided you have authorization to assess that code.